Avoiding repeated uploads of the same dataset or document is possible for developers on Claude Models on Google Cloud (Anthropic managed). A stored file can appear by `file_id` in a Messages API request, and it can equally be used in a Managed Agents session, with any of the models. This capability comes from the Files API, which that platform supports for both of these APIs.